**Q: My plan is to report how each Claude Code session ended by watching the runner's completed and failed counters in Prometheus. Is that a good approach?**

Use the `post-session` hook for that. In a Claude Code self-hosted environment (public beta on Team and Enterprise plans), the hook is the way to report a session's outcome, rather than the runner's lifecycle counters `sessions_completed_total`, `sessions_failed_total` and `sessions_interrupted_total`. On one-shot runners (`--capacity 1` with the default `--drain-grace-sec 0`), scrapes rarely catch those counters before the runner exits.

The hook gets the variable `CLAUDE_RUNNER_EXIT_REASON`. Its classification differs from the counters: a release, a startup timeout, a server deassign, and an archive or delete that the poll noticed first are reported as `interrupted`, while the counters record them as `completed`.